The orchestra's ticket-office assistant and its music-library assistant both reach Claude through private links, one installed with Helm and one with Docker Compose. Both were given the wrong identifier, and the sole sysadmin needs to know which line to change in each.

For a Claude Enterprise MCP tunnel, the setting names depend on the install type:

- **Helm:** `tunnel.domain` or `tunnel.id` in the values, normally `values.yaml`
- **Docker Compose:** `TUNNEL_DOMAIN` or `TUNNEL_ID` in the `.env` of the first host

The right values come from an Owner (the Owner or Primary Owner role), who reads them on the correct tunnel's page under **Organization settings > Tunnels** in claude.ai. The sysadmin replaces each wrong value and leaves the edit undeployed, since credentials for the correct tunnel may have to come first. An Argo CD install turns off automated sync before any edit.